**My second call to `claude-opus-5-6` felt faster. Is that proof prompt caching kicked in?**

A feeling about speed isn't the check. The Claude Messages API reports prompt caching in the `usage` object of each response, and two fields there are the ones to read: `cache_creation_input_tokens` and `cache_read_input_tokens`. Capture the curl output in a variable, then pull both values with `jq`:

```bash
echo "$response" | jq -r '.usage.cache_creation_input_tokens'
echo "$response" | jq -r '.usage.cache_read_input_tokens'
```

Here `$response` holds the JSON body returned by `https://api.anthropic.com/v1/messages` for a request that carried `cache_control`. Parse it with `jq` rather than `grep` or `sed`, since JSON strings can contain quotes, escapes or multi-line content that break regex parsing.